**Decision guide: choosing the reference and wording the result**

Every figure below the Data Note in the Portfolio Drift Analysis produced by the portfolio-rebalance-review skill (Anthropic's Claude for Financial Advisors plugin, file `templates/drift-analysis.md`) names its reference, the standard against which the household is measured, in one exact form. What is on file determines the label. IPS stands for investment policy statement.

| What exists | Label |
|---|---|
| An IPS | `IPS dated [date]` |
| An assigned model | `assigned model [name], as of [date]` |
| Advisor-supplied bands | `target bands the advisor supplied — no IPS on file` |
| An illustrative model | `advisor-selected illustrative model [name] — not a client IPS` |
| A quoted tolerance | `stated tolerance captured [date] by [the meeting-intelligence tool or CRM], quoted: "[as stated]" — context only, no within/outside computed from it` |
| A numeric tolerance | `stated numeric tolerance captured [date]: "[as stated]"` |
| Nothing | `no stated reference on file` |

**Where does the label first appear?** In the opening sentence of the Executive Summary, matching the drift table's label exactly. That summary is three or four sentences long and covers the household's position and the one or two most important differences.

**How is a difference described?** As within or outside the reference, or with "no stated reference on file" when none exists. Good and bad are not used, no suitability call is made, and the tables must support every statement.

**Does a draft rebalance plan follow?** If so, the summary mentions it in a clause and names only the sleeves, meaning portfolio portions, that it addresses.

**Is the sleeve outside its band illiquid?** Then it cannot be traded back, so the drift section treats the breach as a pacing signal and not a trade instruction.